Imperative phrasing is one of the principles for writing the `description` field of an Agent Skill, the text an agent reads to decide whether to load the skill. It means framing the description as an instruction addressed to the agent. An author writes "Use this skill when..." rather than "This skill does...". The reasoning is that the agent is deciding whether to act, so the description should tell it when to act.